**How can I tell whether a Managed Agents session is working, waiting on me, or finished? Does "terminated" mean it crashed?**

Four status events on the beta Claude Managed Agents stream (`GET /v1/sessions/{session_id}/events/stream`) cover this:

- `session.status_running` means the session is actively running and the agent is working.
- `session.status_idle` means the agent has paused and is awaiting user input.
- `session.status_rescheduled` means the session is recovering from an error state and is rescheduled for execution.
- `session.status_terminated` means the session has ended.

Termination doesn't necessarily mean a crash, since it can result from either an error or completion. Problems during session execution are reported by a separate event, `BetaManagedAgentsSessionErrorEvent`.